Long troubleshooting sessions in a 3D-printer support tool trim old tool results to save space. The maintainer suspects that Claude Opus 5.5 handles the later turns differently, but has only anecdotes.

Claude Opus 5.5 has preserved thinking: the Claude API checks each replayed `thinking` block against the conversation that produced it, and trimming an earlier tool result invalidates the blocks after the edit. The eval can price that loss. Leave the harness unchanged, set `drop_block` in the eval runner's configuration (not in production code) so that mismatched reasoning is dropped rather than failing the request, and record `input_transformations` for every response. Join those records to each conversation's score and token usage. The joined data shows whether conversations that lost reasoning scored worse or used more tokens, and by how much. Count lost blocks per conversation, keyed by `signature`, because one stale block reappears on every later request.